Claude Tag, the Slack product on Team and Enterprise plans, is commonly used for three kinds of coordination work. Tracking projects and chasing approvals means standing status digests, plus follow-ups that run until an approval lands. Turning threads into docs and tickets takes a settled discussion and produces the decision doc, the customer reply, or the filed tickets. Working from one's own channel covers scratch questions, digests of channels the person doesn't follow, and follow-ups on what the person said they'd do.